Limits for Claude's Files API, Skills API, and Token Counting API can't be read through the Rate Limits API, because both of its list endpoints, organization and workspace, leave them out. Asking for them is still accepted, and the response simply holds an empty `data` list. An empty result here reflects what the endpoints report and shouldn't be read as a statement about the limits themselves. The three `group_type` query values that behave this way are `files`, `skills`, and `token_count`.